Sending a large file while keeping a Claude chat from becoming bloated is one of the stated uses of a plugin that uploads files to WeTransfer. The claim comes from the Claude marketplace listing for the WeTransfer plugin, which says users can send large files without bloating the conversation.